Opus, Sonnet and Haiku account for thirteen of the models supported by the Claude Console's builder for Claude Managed Agents, which is in beta on every model.

* Opus: `claude-opus-5-6`, `claude-opus-5-5`, `claude-opus-5`, `claude-opus-4-8`, `claude-opus-4-7`, `claude-opus-4-6`, `claude-opus-4-5-20251101`
* Sonnet: `claude-sonnet-5-6`, `claude-sonnet-5-5`, `claude-sonnet-5`, `claude-sonnet-4-6`
* Haiku: `claude-haiku-5-5`, `claude-haiku-4-5-20251001`

Fable and Mythos models are supported in addition to these.